A deployment runbook or a security review checklist is needed only while that job is underway, yet anything written in a root CLAUDE.md file stays in Claude Code's context for the entire session. For multi-step procedures like these, Anthropic's June 18, 2026 article on steering Claude Code recommends a location where the full text is loaded on invocation and not before. That location is the `.claude/skills/` directory, and the mechanism is called a skill. By the article's advice, a 30-line procedure should move out of CLAUDE.md and into one.